Marcus is a consultant with one Claude account for his own projects and another belonging to a client's organization. Every time he signs in to Claude Academy, he ends up in the wrong one. When a person has several Claude accounts or organizations, Claude Academy connects to whichever one is signed in at claude.ai at the moment of authorization. The choice is therefore made on claude.ai. To switch, Marcus signs out of claude.ai, signs back in with the account he wants his learning under, and then tries the Academy sign-in again. Academy attaches to the account he is now signed in to.